**Q: Under `tools.agent_toolset_20260401` I see settings for individual tools, but is there also somewhere that shows the fallback settings?**

There is. In the Anthropic Terraform provider's `anthropic_beta_bedrock_agent` data source, which reads a Managed Agents agent on Amazon Bedrock, `tools.agent_toolset_20260401` has two read-only attributes. `configs` is a list of per-tool configurations, covering tools such as `bash`, `edit` and `web_search`. `default_config` is the resolved default configuration for agent tools, and it is the one you are asking about. Their types differ: `configs` is an Attributes List, while `default_config` is a single Attributes object. The parent `tools` list is returned with every default filled in.